**A mentor's reply: "Should I send a patch for stop sequences?"**

Hi Jonas,

You asked whether to add stop sequences, the strings that end generation when they appear, to Claude for Foundation Models and submit the change. Two things stand in the way.

The first is technical. This Swift package, currently in beta, presents Claude through Apple's Foundation Models provider protocol, and that protocol has no counterpart for stop sequences. Beta headers are missing for the same reason. An app that uses the package cannot set either one on its requests.

You also mentioned a plan to work through the named gaps one at a time until the package matches the Messages API. The named gaps are prompt caching controls, stop sequences, batch processing, the Files API, token counting and beta headers. Those six are examples. Any other Messages API feature that Apple's protocol cannot express is equally unavailable through the package, whether or not it appears among them.

The second obstacle is procedural. While the beta period lasts, the `ClaudeForFoundationModels` repository is not accepting pull requests from outside contributors. Bug reports are welcome, and they go in the repository's GitHub issues, so use that route when you find a defect.

You can still study the code. The package carries the Apache 2.0 license, and https://github.com/anthropics/ClaudeForFoundationModels holds the source, a runnable example and the issue tracker. Running the example takes Xcode 27 (beta) and one of the OS 27 betas.

For a project that depends on stop sequences or beta headers, call the Messages API directly through one of the Client SDKs, which cover other languages.

Best,
Ines